**Dollars or cents for cost in chat and session tag reports?**

Cents. In a Usage and Cost Analytics API report with chat and session tags, which is in beta for eligible Claude Enterprise organizations, cost amounts are expressed in cents, so an amount of 25000 means $250 USD. The Python SDK exposes the figure on each row as `row.cost.amount`. With `rows` returned by `client.beta.organization.analytics.cost.list`, this loop labels the unit correctly:

```python
for row in rows:
    print(f"{row.cost.amount} cents")
```

Divide by 100 before placing the number in a column labeled in dollars.